**Our company already runs on Amazon Bedrock. Can staff use Claude Desktop with the model running through that, and would we lose Cowork?**

They can, and you keep Cowork. The offering is called Claude on third-party platforms. It provides the full Claude Desktop experience, including Cowork (where a person hands Claude a goal on the desktop and returns to completed work), while model inference goes through a provider you choose. The options are Google Cloud's Agent Platform, Amazon Bedrock, Microsoft Foundry, or a gateway that you operate. Amazon Bedrock is on that list, so your existing provider qualifies. This is the product to pick whenever an organization wants Claude to run through its own cloud provider.